`mcp_server_name` on an `mcp_toolset` entry identifies the MCP server that the toolset belongs to in Claude Managed Agents (beta). Its value must match the `name` of a server in the agent's `mcp_servers` array. In this Python SDK example both are `github`, and `always_allow` lets the server's tools run without confirmation:

```python
agent = client.beta.agents.create(
    name="Dev Assistant",
    model="claude-opus-5-6",
    mcp_servers=[
        {"type": "url", "name": "github", "url": "https://mcp.example.com/github"},
    ],
    tools=[
        {
            "type": "mcp_toolset",
            "mcp_server_name": "github",
            "default_config": {"permission_policy": {"type": "always_allow"}},
        },
    ],
)
```